Positioning a layer correctly in a Zoom app requires knowing which unit the coordinates use, and the two Layers API modes differ on this. Immersive mode works in CSS pixels. Camera mode works in raw pixels of the virtual camera frame, whose size (1280x720 by default) is called the `renderTarget`. In the partner-built Zoom plugin's camera mode example, `rtWidth` and `rtHeight` hold that size, so a bottom-third overlay is computed from them:

```javascript
await zoomSdk.drawWebView({
  x: 0, y: rtHeight * 0.67,
  width: rtWidth, height: rtHeight * 0.33,
  zIndex: 2
});
```